**`jti` and the three timestamps in a Managed Agents grant**

`jti` is a unique ID that Anthropic places in a Claude Managed Agents workload authorization grant, the beta JWT exchanged for an MCP server access token. Anthropic also sets three times: `iat` is the issue time, `nbf` the not-before time, and `exp` the expiry time. This excerpt comes from a sample grant:

```json
{
  "iat": 1796745600,
  "nbf": 1796745585,
  "exp": 1796745645,
  "jti": "K7QZ3M2XVBN4WJ5RT6YHCD2PLE"
}
```